**`tool_use_id`**

`tool_use_id` is a property of the tool result block, the block that returns a tool's output to Claude in the Claude API. Its value must match the `id` of the tool use block, Claude's request for the call, that the result corresponds to. In Python, copy it from the request:

```python
tool_use = next(b for b in response.content if b.type == "tool_use")

result = {
    "type": "tool_result",
    "tool_use_id": tool_use.id,
    "content": "15:04:22",
    "is_error": False
}
```